**Briefing: reviewing churn and funnel analyses with `/validate-data`**

Anthropic's Data Analyst plugin includes `/validate-data`, a command for checking an analysis before sharing it. Its three example uses are a quarterly revenue analysis headed to an exec team, a conversion-funnel SQL query submitted with its results for a logic check, and this churn comparison:

```
/validate-data Check my churn analysis -- I'm comparing Q4 churn rates to Q3 but Q4 has a shorter measurement window
```

**What to write down.** The skill's documentation template asks that each time period be defined by start date, end date and timezone, which makes a shorter Q4 window visible. Definitions also state exactly how each metric is calculated and how segment membership is determined. Tables carry an "as of" date, and files note their origin. Each assumption comes with why it is reasonable, each limitation with its potential impact on conclusions, and each key finding with supporting evidence. All SQL queries appear with comments, followed by caveats the reader should know before acting.

**What to check the reasoning for.** The skill lists seven "other statistical traps":

- Simpson's paradox, where a trend reverses between aggregated and segmented data
- Correlation offered as causation without supporting evidence
- Small samples that make conclusions unreliable
- Outliers that disproportionately affect averages, which raises the question of using medians
- Multiple testing or cherry-picking significant results
- Look-ahead bias, where future information is used to explain past events
- Time ranges cherry-picked to favor a particular narrative